A memory store that already exists can be placed under Terraform management, and the identifier needed for this is its memory store ID, which has the form `memstore_...`. Substitute that ID for the placeholder here:

```shell
terraform import anthropic_beta_memory_store.example_beta_memory_store '<memory_store_id>'
```

The command imports the store, a container for agent memories, at the address labeled `example_beta_memory_store`, as an `anthropic_beta_memory_store` resource of the Anthropic Terraform provider.